Alt+Y and Shift+Alt+Y became the Windows shortcuts for the Claude Code VS Code extension in version 2.1.335 (December 3, 2026). Alt+Y focuses Claude, and Shift+Alt+Y opens a new tab. The extension moved to these keys because Windows takes Ctrl+Esc and Ctrl+Shift+Esc for itself.